Robin (Workplace), the integration that connects Claude to the Robin workplace platform, names its tools with the prefix `graphql-mcp-server-`. The part after the prefix describes the action. Its desk-booking tools include these four, whose names refer to finding available desks, checking desk availability, booking a desk, and ending or cancelling a desk reservation:

```
graphql-mcp-server-find-available-desks
graphql-mcp-server-check-desk-availability
graphql-mcp-server-book-desk
graphql-mcp-server-end-or-cancel-desk-reservation
```